**Q: I've run litigation portfolios for years. I assume the claude-for-legal matter briefing will forecast the case, suggest a strategy and adjust the log if things have shifted?**

It does none of those three. The `matter-briefing` skill in the litigation-legal plugin lists them as outside its scope. It does not predict outcomes, because the risk rating is a captured judgment, not a forecast. It does not recommend strategy; it surfaces questions, and counsel answers them. It also does not re-triage, meaning change the matter's recorded fields, because "this skill reads, doesn't write." To re-triage a matter, you run `/matter-update` with field changes.